Client-side trimming, context editing and server-side compaction all shrink a Claude API conversation, but they cost prompt cache restarts at different rates. Trimming in application code on every turn restarts the cache on every turn. Context editing, which clears older content on the server, restarts it only when a clear happens. Server-side compaction restarts it only when it summarizes. Between those events, calls can keep reading the cache and skip reprocessing the prefix.